**Q: Does Claude Desktop on a third-party provider still send crash logs or usage analytics to Anthropic? Can we turn that off?**

It can send both, and you can switch both off. Claude Desktop on third-party (3P) routes model inference through the provider you configure, while crash reports and product analytics go to Anthropic. Before they are sent, they are scrubbed of conversation and user data.

If you want none of this telemetry sent, crash reports and product analytics can be fully disabled through configuration keys. They are independent of the optional export of session activity to your own OpenTelemetry collector.